A student on an internship has written handlers for video events in a meeting app for a veterinary clinic, yet none of them ever runs. He wrote the class but never told the meeting about it.

The `CameraControlManager` example in the Zoom plugin's Meeting SDK guide for Windows shows the missing step. The class implements `IMeetingVideoCtrlEvent`, the interface that holds the video callbacks. It then registers itself: it gets the video controller with `meetingService->GetMeetingVideoController()` and calls `SetEvent(this)` on it.

```cpp
class CameraControlManager : public IMeetingVideoCtrlEvent {
private:
    IMeetingVideoController* m_videoCtrl = nullptr;

public:
    void Initialize(IMeetingService* meetingService) {
        m_videoCtrl = meetingService->GetMeetingVideoController();
        if (m_videoCtrl) {
            m_videoCtrl->SetEvent(this);
        }
    }
    // ... implement other required callbacks
};
```

The example calls `SetEvent` only when the controller pointer is not null. Passing `this` makes the manager object itself the receiver of the callbacks.